# Decision Guide: Tuning Retry Settings for a Zoom RTMS Bot

An RTMS (Real-Time Media Streams) bot is a read-only service that subscribes to a Zoom meeting's media over WebSockets without appearing in the participant list. The `rtms` skill of the partner-built Zoom plugin for Claude, in the anthropics/knowledge-work-plugins repository, includes an RTMS bot example whose retry and timeout settings can be adjusted. Its advice depends on the conditions the bot runs under.

**Is the network slow or congested?** Raise `connection_max_attempts`, which caps initial connection attempts and defaults to 5. Lower it when fast failure detection is needed.

**Is latency high?** Raise `connection_retry_delay_ms`, the constant wait between initial attempts, from its default of 5000 (5s). On a local, low-latency network, lower it.

**Is the meeting critical, or the network unstable?** Raise `reconnect_max_attempts`, which limits reconnections after a mid-stream failure and defaults to 3. For cost-sensitive batch processing, lower it.

**Are connections international?** Raise `reconnect_base_delay_ms`, the initial delay of the exponential backoff, from 2000 (2s). A local network is the case for lowering it.

**Might meetings start late?** Raise `webhook_wait_timeout_ms`, the time the bot waits for Zoom's webhook, from its default of 300000 (5 minutes). Fast failure detection again calls for a smaller value.

The example recommends these ranges:

| Setting | Recommended range |
|---|---|
| Connection attempts | 3-10 |
| Connection retry delay | 2s-15s |
| Reconnect attempts | 2-5 |
| Reconnect base delay | 1s-5s |
| Keep-alive interval | 3s-30s |

The keep-alive interval is `keepalive_interval_ms`, the time between pings, with a default of 5000. The example attributes its 3s floor to Zoom's docs.